The chief of staff at a growing nonprofit, Omar, is drafting ground rules so that AI agents joining staff teams actually know what is going on.

Anthropic's "Building effective human-agent teams" (June 24, 2026) lists what working in public, meaning sharing information openly inside the organization, looks like at Anthropic:

- Choose a handful of company security boundaries, with workspaces and document sharing settings that match each one.
- Default new channels to public within the organization, and ensure decisions land in channels, docs and meeting notes every time.
- Write artifacts and meeting notes so agents can find them, since agents are now a primary consumer of team documentation.
- Give AI the tools and information it needs for its job.

Anthropic notes that defaulting information to internally public can require cultural shifts, but calls the difference between teams with and without context "too stark to ignore."